**Q: I'm new to the NVIDIA OpenShell demo in anthropics/claude-quickstarts. Before I edit `policy.yaml`, what is actually in it?**

The file has three parts: `filesystem_policy`, `landlock`, and `network_policies`. The demo lives in `managed-agents/self-hosted-sandboxes/openshell` and runs each Claude Managed Agents session in its own OpenShell sandbox on hardware you control, and `policy.yaml` is what confines that sandbox.

`filesystem_policy` lists the paths a process in the sandbox can open. `landlock` concerns the Linux kernel feature that enforces those paths, and sets whether a sandbox may start when the kernel cannot enforce them. `network_policies` holds the network rules; in this demo it has a single rule, covering requests to `api.anthropic.com:443`.